The command substitution `$(ant auth print-credentials --access-token)` is how a shell command places an OAuth token from Anthropic's `ant` CLI into a raw HTTP request to the Claude API. It belongs right after the word `Bearer`:

```sh
-H "Authorization: Bearer $(ant auth print-credentials --access-token)"
```

The flag is required here. If it is dropped, the substitution expands to the entire credentials JSON in place of the token, and the request comes back with an empty response or fails with an HTTP/2 protocol error.